**What's a vault for in Claude Managed Agents? My Agent SDK project connects to MCP servers and never needed one.**

A vault is how a session supplies MCP credentials. The Claude Agent SDK lets you configure and authenticate MCP servers in one place, the `mcp_servers` option (TypeScript: `mcpServers`), so that project had no separate place for credentials. Claude Managed Agents (beta) divides the same information between two objects. The agent carries the declarations of the MCP servers. The session provides the credentials for them through a vault. When you migrate, split your existing `mcp_servers` setup along that line: declare the servers on the agent definition, and provide the authentication details through a vault on each session.